Document Skills is a plugin listed in the Claude plugin marketplace on claude.com, at claude.com/marketplace/plugins/document-skills. Its listing shows the developer tier "Verified". The marketplace explains that label in one sentence: "Verified plugins come from developers whose identity Anthropic has verified." As worded, the tier is a statement about the identity of the developer behind the plugin.